**Aren't Anthropic's two legacy cost reporting APIs just the same thing under different names? I figured either key would open either one.**

They are separate APIs, and each serves exactly one product. The legacy Usage and Cost API is for Claude Console (Claude Platform) organizations and takes an Admin API key or another Admin API credential. It isn't available to Claude Enterprise. The legacy cost and usage endpoints of the Claude Enterprise Analytics API are for Claude Enterprise (claude.ai) organizations and take an Analytics API key. They aren't available to Claude Console organizations.

So a Console organization can't use the Enterprise endpoints, and an Enterprise organization can't use the Usage and Cost API. The API that both products can call is the Usage and Cost Analytics API, which is in beta.